A Claude Code user may run the example command from example-plugin (anthropics/claude-plugins-official) with arguments after its name, for instance `/example-command my-argument` or `/example-command arg1 arg2`. The command's Markdown body needs a way to refer to whatever arguments were supplied, and `example-command.md` handles this under its "Arguments" heading with a placeholder. That placeholder is `$ARGUMENTS`:

```
## Arguments

The user invoked this command with: $ARGUMENTS
```